**Q: What actually makes Anthropic stop storing a Security posture attestation?**

The general rule names two events: someone clears the attestation, or Anthropic deletes it along with your organization. An attestation is the record, made on the Security posture page in claude.ai, of how your organization stands on a security control. It has fields (the control, value, dates, and the attesting account) and a comment (the written answer saved with it), and Anthropic stores both until one of those events happens. Attesting again is a separate case: unless the save is refused, the fields are replaced and the comment is kept, replaced, or deleted. One exception applies to failures. If an error occurs while someone clears or replaces an attestation, its comment might stay stored.